While upgrading a hotel-booking assistant, an engineer rewrites every test stub to expect `Authorization: Bearer <key>`. Most tests pass, but the ones for the service built on Anthropic's Foundry client fail.

Those stubs were right before the edit. The Anthropic SDKs for Claude API version `2026-10-21` move API keys from `X-Api-Key` to the `Authorization` header, but the Foundry clients are the exception and send their key as `x-api-key`:

- Python: `AnthropicFoundry`
- TypeScript: `apiKey` in `@anthropic-ai/foundry-sdk`
- C#: `AnthropicFoundryApiKeyCredentials`
- Go: `APIKey` in `foundry.ClientConfig`, or `ANTHROPIC_FOUNDRY_API_KEY`
- Java: `apiKey` on the `FoundryBackend` builder
- PHP: `Anthropic\Foundry\Client`
- Ruby: `Anthropic::FoundryClient`

The engineer should restore the `x-api-key` expectation for the Foundry tests. Any proxy or log filter that handles Foundry traffic needs to keep reading that header as well.